Priya set a Slack tool to "Always allow" on the support team's custom role, yet the agents still confirm each call. Her company is on a Claude Enterprise plan, and the agents' role is set to "Custom," so she expected her change to take effect.

The cause is the organization-wide tool policy, a per-tool setting made for each connector under Organization settings > Connectors. That policy is the ceiling. For each tool, Claude compares the member's role grant with the policy and applies the stricter of the two. Role grants can narrow access within the policy, but they can't widen past it.

In Priya's case the policy says "Always ask," and combined with a role grant of "Always allow" the result is "Always ask." If either layer were "Blocked," the tool would be blocked. To let agents skip confirmation, the policy for that tool must also be "Always allow."